Choosing a model is a guide in the Claude Platform docs that helps a developer establish criteria and then pick the right Claude model for a use case. Its URL is https://platform.claude.com/docs/en/about-claude/models/choosing-a-model. The latest models differ in ways that such a decision can weigh: Claude Haiku 5.5 has the fastest comparative latency, Claude Sonnet 5.6 is fast, and Claude Opus 5.6 and Claude Fable 5.2 are moderate.